A support team lead tells her demo mail assistant, "Make it quicker for me to pass problem reports along." She is curious what has to be worked out from that sentence before any code gets written.

The action-creator skill in Anthropic's Email Agent Demo makes understanding the user-specific workflow its first step. It tells Claude to parse the request for four things. User context means the person's specific vendors, customers or teams. The operation is the specific action needed, such as sending to ACME Corp or forwarding to the engineering team. Parameters are what varies per execution, such as invoice number, priority level or days old. Frequency is how often the action will be used. For her request, the team could be engineering, the operation forwarding and the parameter a priority level. Writing the action template file is step two.